**Telling Claude which parts of a repository to preserve**

Describing the desired edit is only half of a good request when Claude Code works independently on a GitHub repository in the cloud. The user also needs to say which things must be left as they are, since Claude carries on without active supervision and the result arrives later as a pull request. Someone asking for a large class to be split into smaller services, for instance, can add that every test must still pass. Anthropic's tip for Claude Code cloud sessions is to define in the prompt both what should change and what should stay the same.